A consultant copied an old `settings.json` onto a new laptop, and Claude Code now reports a validation error. The file contains a zero he once entered for the cleanup period, and he remembers that back then his past conversations never seemed to be saved.

The two observations share one cause, this entry:

```
cleanupPeriodDays: 0
```

In versions before 2.1.89, a value of `0` silently disabled transcript persistence, so transcripts were not kept and nothing said so. Claude Code 2.1.89, released April 1, 2026, changed that: the value is rejected with a validation error. To clear the error he has to remove or change the zero in `settings.json`, since Claude Code stopped accepting it from that version on.